Getting the same checks applied in every Claude Code session, without a person having to remember them, is the reason to package those checks as skills. The agent runs tests, linters or custom checks on what it produced and repairs any failure before it proceeds, repeating the cycle as needed. Delba de Oliveira's July 22, 2026 article on claude.com calls this cycle a verification loop.